**Q: I ran a patent check on our new gadget with Anthropic's ip-legal plugin and now I have to meet an attorney. Does it give me anything to bring along?**

If your Role is set to Non-lawyer, it does. The `/ip-legal:fto-triage` skill, which takes a first look at patents that might block a product, instructs Claude to generate a 1-page brief for an attorney, intended to cut the time that conversation takes. The brief summarizes:

- the product description
- the jurisdictions in scope
- the search that was run, and what wasn't searched
- the patents surfaced, with the first-pass claim-chart reads (each claim element compared with the product)
- the open questions
- three questions to ask the attorney